# Worked Example: From Constraint Check to Provisional Bid

This walkthrough follows two sample outputs from `bid-no-bid.md`, a reference file of the `customer-inquiry-intake` skill in Anthropic's Claude for Manufacturing plugin. The skill recommends whether a plant should bid on an RFQ (request for quote).

**Step 1, the check.** The request is compared with the capability profile that the `onboarding` skill captured: materials, processes, size envelope, demonstrated tolerance capability and certifications held. Claude is told to name each violated constraint precisely, as in this sample:

> "True position of 0.0005 in on the 4x mounting holes is below this plant's demonstrated capability on 3-axis milling, which is 0.002 in. Everything else on this line — 6061-T6, the envelope, clear anodize — is within profile."

An estimator reading this may know that a different machine holds the tolerance, that the customer will accept a deviation, or that this is the reason to decline. A general fail such as "Does not meet plant capability" conveys none of that.

**Step 2, the score.** Three inputs are weighed, using the estimator's own priorities where those are known. They are capability (how far inside or outside the demonstrated envelope the job sits), the step 1 violations (count, severity, and whether each has a plausible workaround), and actual cost on comparable prior jobs, taken from closed work orders in the ERP, NetSuite or Infor M3.

**The output.** Scoring happens at once on what is known, since most RFQs arrive with at least one gap. While questions remain open, the recommendation is provisional and names the answers that would change it. A second sample, for a different job, shows the form:

> "Provisional bid. If the material is 4140 rather than 4130 this becomes a no-bid — we have never held this tolerance in 4140 on this process."

The estimator now knows which answer to chase.